**Q: If the Claude Security plugin's Early Reachability Audit can't go online, how does it know what message order a protocol requires?**

It labels each ordering requirement by where it came from:

- **spec-verified**: checked against a copy of the protocol's written definition inside the target. No documentation is fetched, and nothing outside the target is read.
- **spec-recalled**: quoted from knowledge, with no such copy.
- **code-reconstructed**: taken from the code's own declared intent, such as state enums, assertions, comments and the handling of the symmetric peer. This applies when no written definition exists.

Where neither a written definition nor declared intent exists, the message type is unconstrained. The audit records which origin applies, and recalled and reconstructed requirements are marked as weaker evidence.